# From proposal to PENDING: the last stages of a TRES rollup rule

The tres-rollup-rules skill, part of the TRES Finance plugin for Claude Code, proposes rollup rules. A rollup rule consolidates repetitive sub-transactions into one aggregated entry per day or month. Once the candidates have been validated, the skill directs Claude through four stages.

**Step 3b: the proposal table.** Claude is told to show a numbered markdown table in chat, with one row for each proposed rule, so that the user can approve by number. Its columns are #, Rule Name, Wallet (id), Asset / Platform, Direction, Filter, Volume (sub-tx / tx), Interval and Validated Impact. The priority hint is HIGH above 1000 sub-transactions, MEDIUM for 200–1000 and LOW below 200.

**Step 4: user review.** Four choices are offered: approve all, approve specific rules by number, provide feedback so Claude re-analyzes, or cancel. Claude must wait for the answer, and the skill states: "Never create a rule without explicit confirmation."

**Step 5: creation.** Approved rules go in a batch through the `execute` tool of the TRES Finance MCP connector:

```graphql
mutation CreateRollupRules($rules: [RollupRuleCreationRequest]!) {
  createSubTransactionRollupRules(rules: $rules) {
    results {
      rollupRuleId
      validationIssues { blocking type message }
    }
  }
}
```

**Step 6: outcomes.** Each result gets a color. Green means a `rollupRuleId` came back with no `validationIssues`. Yellow means the rule was created with only non-blocking issues. Red means an issue had `blocking: true`, no `rollupRuleId` was returned, and Claude quotes the `message`. A newly created rule begins in `PENDING` status and activates on the next processing cycle.